**Q: Dead refresh token. What error should my token endpoint send back to Claude?**

Return `invalid_grant`. When a refresh token for your remote MCP server is no longer valid, Claude needs the error code that complies with RFC 6749, the OAuth 2.0 specification. Don't answer with `invalid_request`, and don't substitute a custom code of your own. Using `invalid_grant` is one of the steps for avoiding refresh failures in Claude.

Check this path carefully, because Claude refreshes reactively on a `401` response and also proactively, up to five minutes before the stored expiry. The requirement holds across claude.ai, Claude Desktop, Claude mobile, Claude Code, and Cowork, which share the same authentication infrastructure.